**Reference: reaching the Verification Portal from each Claude environment**

A company that offers zero data retention (ZDR) to its customers needs Anthropic's eligibility list or approved criteria to check who qualifies, and it receives the list only after accepting the Platform Zero Data Retention terms. An admin of the organization that creates the company's user profiles does the accepting, under **Programs** in the Verification Portal. The way in depends on where that organization is.

| Where the organization is | What the admin does |
|---|---|
| Claude API | Signs in at https://portal.anthropic.com/programs/platform-terms and selects the organization |
| Amazon Bedrock | Starts in AWS instead of signing in at that address |
| Claude Platform on AWS | Signs in to the Claude Console from AWS with the **Admin** role, then clicks **Open Verification Portal** on the Grants or Programs page |
| Claude Models on Google Cloud (Anthropic managed) | Opens the Claude Console from Google Cloud, then clicks **Open Verification Portal** on the Grants or Programs page |

The Grants or Programs page is at https://platform.claude.com/settings/grants.

Claude Models on Google Cloud comes in two variants that shouldn't be confused. The table row covers the Anthropic-managed one. On the Google-managed one, the portal might not show the terms until a project is linked for **Customer use**. Ask the Anthropic account team which project to link, and read the guidance titled "Keep ZDR off a Google Cloud project."

The same advice holds anywhere the terms are missing from the portal: ask the account team before going further. Accepting too early carries its own risk, since it can give ZDR to customers who aren't eligible.